**"Archive session" and the model pill in the VS Code extension**

"Archive session" replaced "Delete session" in Claude Code's VS Code extension in version 2.1.257. Archived sessions move to a collapsible "Archived sessions" group at the bottom of the session list, where an Unarchive action is available. The release also added a model pill to the input footer. It shows the current model and opens the model picker, with an Effort row and a "More models" page.